**Q: Main goal of the Idea stage in Anthropic's Founder's Playbook?**

Research-oriented validation. In "The Founder's Playbook: Building an AI-Native Startup," Anthropic uses that phrase for assembling solid evidence on two points. The first is that a real problem exists. The second is that the solution the founder proposes addresses that problem effectively. Timing is part of the goal too: the guide wants this evidence gathered before the founder commits resources to building. The Idea stage is the opening phase of a startup in the guide, and it is described as fundamentally a research and validation exercise.